**`asyncio.TaskGroup` in the Managed Agents tool loop**

`asyncio.TaskGroup` lets the Claude Managed Agents reference custom tool loop for Python (3.11+, `anthropic` 2.19.0+, beta sessions API) answer several tool calls side by side. Tasks are keyed by (step, call ID), where `next_step(call)` returns the approval coroutine, the tool-running coroutine or `None`. Following every streamed event, `update_tasks` cancels tasks whose step has lapsed and launches those newly required.

```python
def update_tasks(group) -> None:
    steps = {(next_step(call), call.id): call for call in calls.values()}
    for key in tasks.keys() - steps.keys():
        tasks.pop(key).cancel()
    for (step, call_id), call in steps.items():
        if step and (step, call_id) not in tasks:
            tasks[step, call_id] = group.create_task(step(call))
```